**Three complications for an avatar edit, compared**

The QuickDesign skill's file `avatar-edit-not-regenerate.md`, in the anthropics/claude-plugins-community repository, distinguishes edit-style prompts for `nano-banana-2`, which modify an uploaded creator photo (`@Image1`), from compose-style prompts, which have the model render a new frame. For UGC (user-generated content) work it favors editing. Three situations might seem to call for composing instead, and the file treats each one differently.

| Situation | What Claude is told to write | When compose-style is allowed |
|---|---|---|
| Several references: avatar, product side view, product top view | An edit-style verb, with the product images addressed as `@Image2` / `@Image3` | Extra product references are not a reason to switch |
| Significant state change, such as an empty mouth where the photo shows a crystal | "Edit @Image1: change her mouth to closed and relaxed (no crystal)." | Only if `nano-banana-2` refuses to honor the edit |
| Complete pose change, such as sitting to standing | "Edit @Image1 to change her pose from sitting to standing in the same room" | Only if the change is dramatic enough that pixel preservation isn't possible anyway |

The wording of the guidance grows more cautious from row to row. With multiple references, the file states flatly that the verb stays edit-style; the product images work as they did before, as pixel anchors, and the verb at the top of the prompt is the only thing that changes. For a state change, Claude should still use edit-style "if possible." For a full change of pose, the file says that edit-style "usually still works," which leaves room for poses too far from the original photo to edit.